Feature parity between a Unity integration of the Zoom Video SDK and the native platforms should not be promised until feature availability has been validated. The Unity wrapper for the SDK may be on a version that trails the native SDK versions, so a native feature cannot be assumed to exist in Unity. This caution comes from the Unity Video SDK skill of the Zoom plugin, a partner-built Claude plugin in the anthropics/knowledge-work-plugins GitHub repository.